**Q: I called `client.Beta.Organization.Users.List` in Go expecting activity data for each person, but it returns `BetaOrganizationUser` items. Where's the activity?**

It's on a different resource with a similar name. In the Anthropic Go SDK, user activity comes from the beta analytics method `client.Beta.Organization.Analytics.Users.List`, which calls GET /v1/organizations/analytics/users. It takes a context and an `anthropic.BetaOrganizationAnalyticsUserListParams` query, and it returns `*pagination.PageCursor[anthropic.BetaAnalyticsUserActivity]` and an error.

```go
// query is an anthropic.BetaOrganizationAnalyticsUserListParams
activity, err := client.Beta.Organization.Analytics.Users.List(ctx, query)
```

The method you called, without `Analytics` in the chain, goes to GET /v1/organizations/users and returns `*pagination.Page[anthropic.BetaOrganizationUser]`. The endpoint, params type, page type and item type all differ between the two.